**Accessibility audit notes for a "Sign in with Claude" button**

*Scope.* The audit covers the Claude button on a web login page and its counterpart in a mobile app. The button comes from Claude Platform OAuth, a prerelease Beta Service that can change and might not be suitable for production use.

*Keyboard focus.* The web button marks focus with this rule:

```css
.claude-button:focus-visible {
  outline: 2px solid var(--claude-button-text);
  outline-offset: 2px;
  box-shadow: 0 0 0 2px var(--claude-button-fill);
}
```

The auditor should see an outline 2 pixels thick in the text color, standing 2 pixels out from the button. The `box-shadow` draws a 2-pixel ring in the fill color around the button.

*Words.* The label is weight 500 in the system's sans-serif font, 14 pixels by default. Its color stays the same and it has no text decoration in the link, visited, hover, focus and active states. On hover, the background switches to the value of `--claude-button-fill-hover`.

*Logo appearance.* The Claude logo comes before the words and is `#D97757` on the light and the dark button alike. At the default 14-pixel font size, on a page whose root font size is 16 pixels, it measures 20 by 20 pixels and sits 10 pixels from the words.

*Screen readers.* The web markup carries `aria-hidden="true"` on the `<svg>` element, which hides the logo. The mobile button is built without HTML, and it hides its logo from screen readers too, since the words already name the button. A mobile build that exposes the logo to screen readers is recorded as a finding.